A law firm librarian is asked by a partner where the knowledge in Thomson Reuters' AI tools comes from, and whether real specialists stand behind it. Anthropic's case study on Thomson Reuters gives two numbers she can pass along. Thomson Reuters uses Claude to power AI features that deliver expertise from 3,000+ subject matter experts to users across all domains, and the company draws on over 150 years of authoritative content.

The reason for bringing in AI follows from that size. Thomson Reuters needed a solution that could leverage its vast professional knowledge base and make expert knowledge more accessible, so that users could better discover it. The solution also had to meet strict accuracy and reliability requirements and keep the company's high standards intact.